**Q: I got a 503 while adding a project tag value. That means nothing was written, right? And could a retry mess things up?**

A `503` doesn't tell you that nothing happened. On the Claude Admin API's Add Project Tag Value endpoint, a write that returns `503` may have applied. Retrying it is safe, so send the same request again.

If the first attempt did go through, the retry finds the value already on the tag key's list, and the endpoint returns such a value unchanged. The endpoint is in beta for eligible Claude Enterprise organizations, so keep the `anthropic-beta: ce-project-tags-2026-10-09` header on the retry.